**Self-test: match the description to the Claude tracing partner**

The Claude API and the Anthropic SDK can export OpenTelemetry (OTel) traces, which are records of requests made up of steps called spans, to partner platforms. Name the partner or partners behind each clue, then check the answers.

1. A product manager wants Claude traces connected to the individual users of an app.
2. A team wants to monitor its agent and also run simulations.
3. An engineer asks for an agent platform that is open source and handles evaluation as well as observability.
4. One partner's description combines AI-powered observability with security.
5. Another partner observes and evaluates agents, and secures them too.
6. Two agent-focused partners are described with the words "active observability" and "agent engineering".
7. A startup uses an all-in-one platform for building products.
8. Which partner is a unified observability and evaluation platform for AI?
9. True or false: Honeycomb, New Relic and Dynatrace are partners.

**Answers**

1. Mixpanel takes Claude OTel traces and ties them to your users.
2. Raindrop offers agent monitoring and simulations.
3. Langfuse is the open-source platform for agent observability and evaluation.
4. Datadog fits this clue.
5. Splunk is the one. Clues 4 and 5 both mention security, but Splunk's description names agents and evaluation.
6. Braintrust is the active observability platform for agents, and LangSmith is the agent engineering platform.
7. PostHog matches, and it can serve as a destination for Claude traces.
8. Arize AI carries that description.
9. The statement is true. All three are observability platforms on Anthropic's partner list: Dynatrace describes its observability as built for the age of AI, New Relic is an intelligent observability platform, and Honeycomb targets the new shape of software.